**Q: What does a Claude Code slash command look like with arguments, tool limits and a model all set at once?**

The frontmatter reference in the plugin-dev plugin's command-development skill shows one as its "Complex Command", a deployment command that uses all the common fields: `description`, `argument-hint`, `allowed-tools` and `model`. The three hinted arguments appear in the body as the positional placeholders `$1`, `$2` and `$3`, Bash is filtered to kubectl and helm commands, and cluster status is checked with inline bash execution.

```markdown
---
description: Deploy application to environment
argument-hint: [app-name] [environment] [version]
allowed-tools: Bash(kubectl:*), Bash(helm:*), Read
model: sonnet
---

Deploy $1 to $2 environment using version $3

Pre-deployment checks:
- Verify $2 configuration
- Check cluster status: !`kubectl cluster-info`
- Validate version $3 exists

Proceed with deployment following deployment runbook.
```